**Q: We make a SaaS product and want AI assistants to use it. I assume that even with the Model Context Protocol we'd maintain one server for Claude and separate ones for each other assistant?**

One server is enough. Under the Model Context Protocol (MCP), a company such as Notion, Figma or Asana builds a single MCP server, the component that exposes its tools and data. That server works with any compatible AI assistant, meaning any assistant that has implemented an MCP client. Anthropic's description is that developers only need to build one integration for all AI connections. Since MCP is an open standard, MCP servers published by developers or companies are compatible with any MCP client.